**Worked example: scopes for a room setup tool**

Suppose a developer is building a tool that adds a Zoom Room, creates a device profile and adds a calendar resource to a calendar service. The granular OAuth scopes below are those that the partner-built Zoom plugin, in Anthropic's knowledge-work-plugins repository, lists for each Zoom API endpoint in its `granular-scopes.md` file. Each scope ends in a level, `:admin` or `:master`.

The tool first calls List Zoom Rooms (`zoom_rooms:read:list_rooms`) and then Add a Zoom Room (`zoom_rooms:write:room`). Both are listed at either level, as are Get Zoom Room profile (`zoom_rooms:read:room`), Update a Zoom Room profile (`zoom_rooms:update:room`) and Delete a Zoom Room (`zoom_rooms:delete:room`).

Next it calls List device profiles (`zoom_rooms:read:list_device_profiles`) and Create a device profile (`zoom_rooms:write:device_profile`). The get, update and delete operations use `zoom_rooms:read:device_profile`, `zoom_rooms:update:device_profile` and `zoom_rooms:delete:device_profile`. All five have `:admin` and `:master` forms.

Calendar work offers no such choice, because every Zoom Rooms Calendar endpoint is listed at `:admin` only. The tool lists calendar services, lists the resources of one service, adds a resource and starts the calendar service sync process. At the admin level, the full set is:

```
zoom_rooms:read:list_rooms:admin
zoom_rooms:write:room:admin
zoom_rooms:read:list_device_profiles:admin
zoom_rooms:write:device_profile:admin
zoom_rooms:read:list_calendar_services:admin
zoom_rooms:read:list_calendar_resources:admin
zoom_rooms:write:calendar_resource:admin
zoom_rooms:update:calendar_service:admin
```

If the tool later fetches a calendar resource by ID, it adds `zoom_rooms:read:calendar_resource:admin`. Removing a resource corresponds to `zoom_rooms:delete:calendar_resource:admin`, and removing a whole calendar service to `zoom_rooms:delete:calendar_service:admin`.